Security guidance in Claude Code and Code Review in Claude Code are the two offerings Anthropic links to security review across the development loop. Anthropic says Claude checks its own edits as it writes and fixes issues in the same session. Specialized agents then re-examine pull requests against the codebase and post verified findings inline, without blocking the team's review gates.